# Decision Guide: Delete, Redact, Cancel or Archive in the Claude API Beta

The Claude API beta has different operations for removing, stopping or hiding a resource. The right one depends on the kind of resource and, for dreams, on its status.

**Is it a single memory in a memory store?** Use DELETE `/v1/memory_stores/{memory_store_id}/memories/{memory_id}`.

**Is it a memory version?** The operation is Redact a Memory Version, sent as POST `/v1/memory_stores/{memory_store_id}/memory_versions/{memory_version_id}/redact`. To look at versions first, list them with GET `/v1/memory_stores/{memory_store_id}/memory_versions` or retrieve one with GET `/v1/memory_stores/{memory_store_id}/memory_versions/{memory_version_id}`.

**Is it a file?** A file uploaded with POST `/v1/files` is deleted with DELETE `/v1/files/{file_id}`. Three GET endpoints let you look at it beforehand: `/v1/files` lists files, `/v1/files/{file_id}` returns a file's metadata, and `/v1/files/{file_id}/content` downloads the file.

**Is it a user profile, the record of one of your end customers?** DELETE `/v1/user_profiles/{user_profile_id}` removes it, for example when the end customer closes their account. If only some details need to change, send POST to the same path, which leaves unsent fields untouched. GET on that path shows what is stored.

**Is it a dream, the asynchronous job that produces a reorganized version of a memory store?** Check its status.

- For `pending` or `running`, POST `/v1/dreams/{dream_id}/cancel` stops the dream.
- For `completed`, `failed` or `canceled`, POST `/v1/dreams/{dream_id}/archive` hides the dream from the default list of dreams.